# Design note: the Gateway-managed Claude Code switch

**Context.** An organization sends Claude Code model requests through a gateway configured on the **Connection** page of the Enterprise Admin Console. In the ordinary arrangement, a terminal that uses this connection follows the console settings that Claude Code supports, and the developer's personal Claude login or API key stays away from the gateway. The **Gateway-managed Claude Code** switch can change who controls the session.

**States of the switch in a terminal.**

1. The console doesn't show the switch. It is off.
2. The setup has an identity provider. The switch makes no difference to Claude Code in a terminal.
3. The switch is on, with **Interactive sign-in** and no identity provider. Terminal behavior changes as described below.

**Behavior in state 3.** A provider that the developer or the computer set remains in use until the developer runs `/login` in Claude Code. From that point the session follows the gateway's own settings, and none of the console settings apply. A disabled tool or a model list entered in the console therefore doesn't govern that session.

**Interaction with `forceLoginOrgUUID`.** This key in a computer's managed settings names an organization and makes the computer accept that organization's commands. In state 3, a computer whose `forceLoginOrgUUID` lists the organization doesn't sign in to the gateway. Claude Code refuses prompts on that computer unless the developer or the computer set a provider or `ANTHROPIC_BASE_URL`.

**Consequence.** An administrator who deploys `forceLoginOrgUUID` should check the switch before developers sign in, since state 3 can leave those computers refusing prompts.